**What to copy from `build-report-lite.mjs`**

`build-report-lite.mjs` shows the escaping pattern that scripts generating custom eval or hillclimb pages follow in the `claude-api` skill: every value passes through one escape function. The pattern applies in text and in attributes alike. It covers everything read from disk, including ids, tags, case text, transcripts, model output, `change.md` and diffs, because all of these count as data and none counts as markup or instructions.